**What shapes does `rubric` accept on a `user.define_outcome` event in Claude Managed Agents?**

Two: inline text or a file reference. `user.define_outcome` is the event that starts an outcome, a target end result for a session, in Claude Managed Agents (beta, header `managed-agents-2026-04-01`). Its `rubric` field carries the markdown criteria used for grading, and the `type` key selects the form. In Python:

```python
# Inline: RUBRIC is a markdown string
inline_rubric = {"type": "text", "content": RUBRIC}

# File: rubric is the object returned by a Files API upload
file_rubric = {"type": "file", "file_id": rubric.id}
```

The text form puts the markdown itself in `content`, while the file form puts the uploaded file's ID in `file_id`. Uploading suits a rubric that you reuse across sessions.